Installing dependencies in a Claude Managed Agents (beta) sandbox on `limited` networking needs registry access. Ubuntu apt uses `archive.ubuntu.com`, `security.ubuntu.com` and `ppa.launchpad.net`. PHP has `packagist.org` and `repo.packagist.org`; Ruby has `rubygems.org` and `index.rubygems.org`. Java gets `repo1.maven.org`, `repo.maven.apache.org`, `services.gradle.org`, `plugins.gradle.org` and `plugins-artifacts.gradle.org`. Go gets `proxy.golang.org` and `sum.golang.org`; Rust gets `crates.io`, `index.crates.io`, `static.crates.io` and `static.rust-lang.org`. Python is served by `pypi.org` and `files.pythonhosted.org`, Node.js by `registry.npmjs.org`, `registry.yarnpkg.com` and `nodejs.org`. All are on Anthropic's changeable list, which opens when `allow_package_managers` is `true`.